**Q: I noticed workers get a token with each piece of work from our self-hosted Claude Managed Agents server. I never created that. Where does it come from?**

The server generates it. That token is an example of one of just three origins for the credentials a self-hosted Claude Managed Agents server accepts:

1. Credentials that you set or created.
2. Credentials that your identity provider issued.
3. Credentials that the server generated itself, such as the token it hands a worker along with each piece of work.

Workers are the programs that take work from the server and run the agent's shell and file tools in your sandboxes. Anthropic isn't among the origins; it doesn't issue or hold any credential that the server accepts.